**Q: My practice has shifted since I set up Legal Builder Hub. Am I right that I can tweak my profile without sitting through the whole setup interview again?**

That's right. The Legal Builder Hub plugin in the Claude marketplace includes a skill named `customize`, which guides you through changes to your Legal Builder Hub profile. It exists so that you can change one thing without re-running the entire cold-start interview, the initial interview that asks what kind of lawyer you are. Among the things `customize` can adjust are your practice profile, your installed starter pack of community legal skills, and your watched registries, which are the registries the plugin searches for skills. In your case, the practice profile is the item to change.